**Uploading a file to the Claude Files API from Go**

The Claude Files API stores a file once so that later message requests can refer to it by ID. In the Anthropic Go SDK the service lives at `client.Files`. The API is out of beta, so no beta header is needed, but this form of access requires Go SDK version 1.65.0 or later.

Step 1: open the file. The `File` field of the params struct accepts an `io.Reader`, and an `*os.File` returned by `os.Open` is one.

Step 2: wrap the reader with `anthropic.File`. This helper takes the reader, a filename and a content type, and attaches the last two for the multipart encoding of the upload.

Step 3: call `client.Files.Upload` with an `anthropic.FileUploadParams` value.

```go
f, _ := os.Open("./upload_me.txt")
defer f.Close()

meta, err := client.Files.Upload(ctx, anthropic.FileUploadParams{
    File: anthropic.File(f, "upload_me.txt", "text/plain"),
})
```

Step 4: keep the ID. The call returns metadata about the stored file, and its `ID` field, here `meta.ID`, is the `file_id` that subsequent message requests use to reference the file.

The method name is easy to guess wrong. It is `Upload`, not `New` and not `Create`, and the struct that goes with it is named `FileUploadParams`. In the example the filename is `upload_me.txt` and the content type is `text/plain`; a PDF would be wrapped as `anthropic.File(report, "report.pdf", "application/pdf")` instead.